**Finding the files behind a Claude Code transcript message**

Starting from a message in a Claude Code transcript, you can locate the raw API request and response files that stand behind it. This needs v2.1.274 or later and file mode, meaning `OTEL_LOG_RAW_API_BODIES=file:<dir>`. Every logged response gets its own JSON line listing `request_file` and `response_file` alongside `message_uuid`, `message_id`, `request_id`, `session_id`, `timestamp`, `model` and `query_source`. Those lines accumulate in the directory you named, in the file `<dir>/index.jsonl`.